`crc_rooms:read:admin` and `crc_rooms:write:admin` are classic Zoom OAuth scopes in the Conference Room Connector (CRC) group, as listed in the Zoom plugin's oauth skill in anthropics/knowledge-work-plugins. The read scope is described as "View all managed Cisco and Polycom rooms information", and its APIs are Get a Managed Room, List Managed Rooms, Get a Room Template and List Room Templates. The write scope is associated with creating, updating and deleting both managed rooms and room templates.